A developer building a meeting-notes summarizer generated a bearer token (an Amazon Bedrock API key) and finds that calls to Claude in Amazon Bedrock are refused. The administrator points out that the inference permission was granted and wonders what is missing.

Token-based calls to the `bedrock-mantle` endpoint require two permissions together:

```
bedrock-mantle:CallWithBearerToken
bedrock-mantle:CreateInference
```

The requirement is the same for short-term and long-term tokens. If the administrator granted only `bedrock-mantle:CreateInference`, then `bedrock-mantle:CallWithBearerToken` has to be added.

The permissions must also sit on the right identity, namely the IAM identity whose permissions the token carries. For a short-term token, that is the IAM identity that generated it. For a long-term token, it is the IAM user the token belongs to. The administrator should identify the token type first, then confirm that both actions are granted to the matching identity.